**Input validation in the notebook Retriever**

The notebook version of the Python `Retriever` class, used for the multi-index RAG (retrieval-augmented generation) pipeline in the Claude Academy course on Claude with Google Cloud's Vertex AI, validates its inputs. It raises an error in four cases: no indexes are given, the query text is not a string, `k` is not positive, or `k_rrf` is negative. The checked values correspond to these signatures, where `k` sets how many top documents are returned and `k_rrf` is the Reciprocal Rank Fusion constant:

```python
def __init__(self, *indexes):
def search(self, query_text, k=1, k_rrf=60):
```